`archived_at` is a date-time field, or null, on the Claude API's `BetaFederationIssuer` object, which represents an OIDC issuer trusted for workload identity federation (WIF). Once the field is set, all WIF rules that reference the issuer reject token exchange. The effect is not limited to one rule; it reaches every rule pointing at that issuer.

```json
{
  "id": "fdis_01SDCCSbTxrXDpWc1phhtcfK",
  "archived_at": "2019-12-27T18:11:19.117Z"
}
```